Suppose the wrong AWS KMS key ends up on a workspace in Claude Platform on AWS. Detaching it is not possible, and neither is swapping in the intended key, so that workspace keeps the one it was given. The irreversible moment in setting up CMEK (customer-managed encryption keys) is the attach step, in which a key is assigned to a workspace.